Changing the quality of video that is already on screen in the Zoom Video SDK for Web is done, in the Zoom plugin's video-rendering guide, by re-attaching it. For each participant the app calls `stream.detachVideo()`, then `stream.attachVideo()` with the new quality, empties the container and appends the fresh element. The quality comes from how many participants have `bVideoOn` set. The guide names this example function `updateVideoQualities()`.

```javascript
// Re-attach with new quality
await stream.detachVideo(participant.userId);
const element = await stream.attachVideo(participant.userId, quality);
```